Sofia administers her logistics company's Claude Enterprise account. A dispatcher tells her that a friend at a firm on a Team plan can have Claude build spreadsheets, while he cannot, and asks her why.

The difference comes from the defaults for Claude Sheets, announced in beta on November 10, 2026. The beta is available on all paid Claude plans, and it works on web, desktop and mobile. On Team plans it is on by default, which explains the friend's access. On Enterprise plans it is off until an admin turns it on.

As the admin, Sofia can make that change herself. She goes to Organization settings > Artifacts and turns on Claude Sheets there. Until she or another admin does so, it stays off for her Enterprise organization.